**Why did an artifact retention setting leave Cowork transcripts alone?**

After a Claude Enterprise organization sets a retention period for artifacts, the Compliance API keeps returning its Cowork sessions from users' machines for just as long as before. The same would hold for a projects period, since neither type reaches local sessions. To alter their retention, the organization opens claude.ai, goes to **Organization settings**, then **Data and privacy**, and sets a finite custom conversation retention period for chats or for all data.